monday CRM is a plugin listed in the Claude marketplace on claude.com. It lets users run their monday CRM in plain language. The listing sums up the plugin in its opening line, "Run your monday CRM in plain language," and then names the kinds of work covered, among them building a pipeline, auditing board health and updating deals from meeting notes.